**`stream.Err()` in the Claude API Go SDK**

`stream.Err()` is the value to inspect when a streamed Claude API response fails in Go. Passing it to `errors.As()` along with a `*anthropic.Error` variable succeeds when the failure was an error event in the stream. An error that is not `nil` and doesn't match that type has a different origin: the connection failed, the client timed out, or the connection dropped in mid-stream.

```go
var apierr *anthropic.Error
if errors.As(stream.Err(), &apierr) {
	// error event in the stream
} else if stream.Err() != nil {
	// connection failure, client timeout, or dropped connection
}
```